**The Directory permission and submitter roles**

The **Directory** permission lets members of a Claude Enterprise organization submit to Anthropic's directory of plugins and connectors. An Owner grants it through a custom role under **Organization settings > Roles**, and this option exists on Enterprise. On both Team and Enterprise plans, an Owner can submit directly. Pro, Max, and Ultra have no role to check: the developer submits from their own account. A member without a qualifying role should ask an Owner.